**Hi all! I'm building a little settings screen in Python, and showing users `claude-opus-4-8` looks ugly. Does Anthropic give a nicer label somewhere, or must I write my own mapping?**

There's no need for your own mapping. The Claude Models API returns a friendly name next to the ID. In the Python SDK, `client.models.retrieve` fetches the metadata of a single model:

```python
m = client.models.retrieve("claude-opus-4-8")
m.id            # "claude-opus-4-8"
m.display_name  # "Claude Opus 4.8"
```

Put `m.display_name` on the screen, and keep `m.id` as the value that you use in requests, since the Claude API needs the exact model ID. Both are read with dot notation.